**Q: What do `[settled]`, `[verify]` and `[verify-pinpoint]` mean in a dpa-review memo?**

They are the three tiers that the dpa-review skill, in Anthropic's privacy-legal plugin (claude-for-legal repository), assigns to citations drawn from model knowledge.

- `[settled]` marks stable, well-known references such as GDPR Art. 28, Art. 33's 72-hour breach notice and SCC Decision 2021/914 by number. Verify them before filing, at lower priority.
- `[verify]` marks real citations that should be checked: implementing regulations, regulator guidance, case holdings, adequacy decisions, SCC modules and versions, UK Addendum / IDTA status, thresholds and effective dates.
- `[verify-pinpoint]` marks subsection letters, clause numbers within SCCs, paragraph numbers and volume/page references. These carry the highest fabrication risk and should always be verified against a primary source.